**A 400 on a later turn of a message thread**

If the first request of a conversation on the Claude Messages API succeeds with `"thread": {"type": "create"}` and a later turn fails with a 400, check whether the body still includes the system prompt or tool definitions. Even this is rejected:

```json
"system": null
```

The rule comes from message threads (beta): a continue request, which sends only the new messages, may contain neither `system` nor `tools` in any form.